Marta is building an automated research helper for her translation agency. It needs to register for online services, arrange deadlines with freelancers, and exchange notes with a partner company's automated helper. She asks what single channel could cover all three. AgentMail's listing in the Claude marketplace offers email as the answer. AgentMail gives AI agents their own inboxes, and its listing says this makes email "a first-class communication and identity channel for agents." The listing names three things that follow: agents can sign up for services, coordinate with people, and talk to other agents. The listing ties this claim to AgentMail being built for two-way conversations, in which an agent reads an incoming thread and responds in context. Marta's three needs match the three uses the listing names.